Priya, a technical writer, built a shortcut in Claude Code that summarizes whatever document she points it at. Before her team starts using it, she wants a list of what could go wrong when it reads files.

Her shortcut is a slash command, a Markdown prompt file invoked as `/name`. The testing-strategies reference in the command-development skill (part of the plugin-dev plugin in anthropics/claude-plugins-official) covers her case as Level 5, File Reference Testing. It lists four things to check:

- The @ syntax, which a command uses to reference a file, loads the file's contents.
- Files that don't exist are handled.
- Large files are handled appropriately.
- Several file references work together.

Priya plans one trial for each item: a normal document, a mistyped path, a very large file, and two documents passed at once.